Summary indexed documents assigns Claude two jobs in sequence. The first is to generate a concise summary for every document in the corpus. The second is to rank how relevant each of those summaries is to the query being asked. What gets ranked is therefore the set of summaries. The method is an advanced approach to retrieval-augmented generation (RAG), the usual means of searching a document collection with an LLM.